**Q: Same tool config on two models, yet on `claude-haiku-4-5-20251001` the sandbox code never calls my tools. I'm on `code_execution_20260120`. Bug?**

That's expected. Claude Haiku 4.5 accepts `code_execution_20260120` and `code_execution_20260521` as tool types on the Claude API, but on this model both behave like `code_execution_20250825`, which offers Bash commands and file operations.

The cause is that programmatic tool calling, the feature that lets code inside the code execution sandbox call the request's other tools, isn't available on Claude Haiku 4.5. REPL state persistence depends on that feature, so it is missing too. Switching to the newer `code_execution_20260521` string won't change anything for this model, and a request being accepted is no sign that those two features are active.